**Q: With no Apollo connection, where does lead-finder get its prospects, and are the results worse?**

When the Apollo data provider isn't connected, the lead-finder skill in Anthropic's Small Business plugin has Claude build the prospect list from public sources such as permit filings, association rosters and review sites. The skill's example of what to tell the owner is:

```
"Apollo isn't connected, so I'll build this from public sources — permit
filings, the property association roster, and review sites. Expect a shorter
list than a data provider would give, but every row will be one I actually
checked."
```

The list will be shorter, but the skill holds that web-sourced lists are often better per row. It tells Claude to say so plainly rather than apologize for taking this path.